A hobbyist developer wants an anatomy explorer whose illustrations are accurate and whose parts can be targeted in code. He plans to ask Claude to draw the organs itself.

Claude Academy's example prompt takes a different route: it tells Claude not to generate diagrams and to use existing ones from the npm package `@ebi-gene-expression-group/anatomogram`. Its SVGs contain accurate illustrations with UBERON ontology IDs already embedded, and those IDs are how elements get targeted. The relevant wording he can give Claude is:

```
Build an interactive anatomy explorer using
@ebi-gene-expression-group/anatomogram from npm.
Use homo_sapiens.male.svg and homo_sapiens.brain.svg.
Don't generate diagrams yourself. Embed the SVGs directly
into the HTML—no fetch requests needed.
```

Because both files are embedded straight into the HTML, the app needs no fetch requests to load them.